Keeping Claude away from certain sites and confining it to a chosen set of sites are alternatives in the Claude API, because a single request cannot carry both kinds of list. Either list is attached to the tool object of a server tool (one that Anthropic runs) that accesses the web. The chosen set goes in `allowed_domains`; the sites to exclude go in `blocked_domains`:

```json
{
  "type": "web_search_20250305",
  "name": "web_search",
  "blocked_domains": ["example.com"]
}
```